The training lead at a hotel group asks for examples of how front-desk staff actually phrase questions to Claude, collected as they happen, to improve an onboarding course. Nothing should be blocked. The developer wonders whether a mechanism built around allow and deny decisions can simply watch.

It can. Inference hooks, offered only to Claude Enterprise organizations, send each governed request to the organization's own HTTPS server as a signed `POST` carrying the conversation transcript. That request body is called a frame. For capture without policing, the server returns the same verdict unconditionally, whatever the content:

```json
{"action": "allow"}
```

It persists the frame after responding. The server still has to answer reliably: a timeout or non-200 status counts as a webhook failure, and the organization's failure handling setting then determines whether that request is blocked or proceeds without inspection.